Tomás is the Primary Owner for a design agency that runs Claude Desktop through a third-party provider (Desktop 3P). He wants per-person numbers before the next budget meeting and wonders whether he must ask forty designers to restart their apps.

He doesn't. In the Enterprise Admin Console, he goes to **Organization settings > Desktop 3P > Telemetry & updates** and turns on the **Report desktop usage to this organization** switch. The switch requires the Owner or Primary Owner role. Each copy of Claude Desktop that is already running picks up the change at its next configuration check, which happens every 10 minutes by default, and begins reporting from then. The switch isn't available to organizations that are HIPAA-ready or that use customer-managed encryption keys.